# Code review: managed settings for auditing shell commands in Claude Code

The change under review adds this block to Claude Code's managed settings. Its description says it will "audit Bash commands and show the URLs that HTTP hooks call."

```json
{
  "env": {
    "CLAUDE_CODE_ENABLE_TELEMETRY": "1",
    "OTEL_LOGS_EXPORTER": "otlp",
    "OTEL_LOG_TOOL_DETAILS": "1",
    "OTEL_EXPORTER_OTLP_LOGS_PROTOCOL": "http/protobuf",
    "OTEL_EXPORTER_OTLP_LOGS_ENDPOINT": "https://siem.example.com:4318/v1/logs",
    "OTEL_EXPORTER_OTLP_HEADERS": "Authorization=Bearer your-siem-token"
  }
}
```

**Comment 1: the export is correct.** The block sends OpenTelemetry events only to the SIEM, with full tool detail for MCP and Bash auditing. Bash and PowerShell commands are recorded by the `tool_decision` and `tool_result` events. Sessions that export to the Enterprise Admin Console's collector skip this setup, and their events are forwarded from that collector.

**Comment 2: confirm approval before merging.** With `OTEL_LOG_TOOL_DETAILS` set to `1`, events gain command strings, server and tool names, and tool input. That material can be as sensitive as the session it came from. Keep the line only if the receiving collector is approved to hold such content.

**Comment 3: the hook claim is wrong.** `OTEL_LOG_TOOL_DETAILS=1` doesn't capture an HTTP hook's URL by itself. Only `hook_definitions` carries the hook configuration, and it additionally requires detailed beta tracing. Please correct the description.

**Comment 4: recording is separate from restricting.** Shell commands can carry session content off a machine, and this block only exports events about them. The managed keys that restrict that path are `sandbox.enabled`, `sandbox.failIfUnavailable`, `sandbox.allowUnsandboxedCommands`, `sandbox.network.allowManagedDomainsOnly` and `sandbox.network.allowedDomains`.